A yoga studio streams classes through its own phone app, and on the test build nobody can get into the room. Tomás, who maintains the app, built it in React Native with the Zoom Video SDK, and the call that joins the session keeps failing.

The Zoom plugin for Claude, in the GitHub repository anthropics/knowledge-work-plugins, has a React Native troubleshooting guide in its video-sdk skill, and its entry for failed session joins begins with two checks.

The first concerns the JWT token used for the session. The guide recommends validating the token's format, its expiry and its claims.

The second concerns order. The guide says to make sure that SDK init and provider setup completed before the join. Tomás should therefore inspect the token on all three points, then trace his startup code and confirm that initialization has finished by the time the join call runs.